One command, two roots: that trips up a developer generating the eval report for a Claude crossword-clue writer. In the Claude API skill, the report builder scripts are relative to the skill's base directory, while the results folder `.claude/hillclimb/<flow>/` is relative to her own project. The fix is to stay in the project and spell out the base directory instead of using `cd` to enter it:

```bash
R="<base directory>/shared/evals/report"
B="$R/build-report.mjs"; [ -f "$B" ] || B="$R/build-report-lite.mjs"
node "$B" .claude/hillclimb/<flow>/
```

`<base directory>` is the "Base directory for this skill" shown when the skill loaded. The second line selects the full viewer when it is present and falls back to the lite builder, which is always extracted. `bun` can replace `node`, whichever is on PATH.